**One unsupported value, two failure styles?**

*Our Model Context Protocol (MCP) server sometimes returns resource links, which the Claude API doesn't support. I'm on the Anthropic TypeScript SDK and writing tests. Should I expect an exception from every MCP helper?*

No, the outcome depends on which helper meets the value. The helpers live in `@anthropic-ai/sdk/helpers/beta/mcp`.

- `mcpMessages()` and `mcpResourceToContent()` throw `UnsupportedMCPValueError`, so tests for prompts and resource content should assert an exception.
- A tool built by `mcpTools()` is handled differently. When it returns such a value, `anthropic.beta.messages.toolRunner()` sends Claude a tool result marked `is_error: true` instead.

An unsupported MIME type is treated the same way as a resource link. `mcpResourceToFile()` accepts any MIME type.